**MCP tool and its `description`**

An MCP tool is a function that an MCP server offers to Claude. Every tool in Anthropic's JavaScript MCP server quickstart pattern carries a `description`, which is the text Claude reads to decide when to call the tool. The quickstart's `roll_dice` tool, registered through the MCP TypeScript SDK, states what it does and what it returns:

```js
description: 'Roll `count` dice with `sides` sides each. Returns each roll and the total.',
```